**Annotated session: from a question about prompt size to an approved measurement**

A developer who maintains a Claude API writing assistant opens with: `/claude-api latency-optimize could our system prompt be leaner?`

**Step 1: the answer.** The workflow describes what the prompt contains, what might go and which part of the wait that would affect. Because the prompt text is the lever here, it runs `/claude-api prompt-audit` on the prompt and reports, for example, a formatting rule stated twice and two length instructions that disagree.

*Annotation:* the audit's pattern tables and keep list are the yardstick for dated, repeated and contradictory instructions. Only the read-only review is used. The subcommand also has billed checks, a full report and a diff, but a quick answer needs none of those. Findings are folded in briefly: where, which pattern, what to do.

**Step 2: the developer replies,** "Let's measure that." One `AskUserQuestion` call appears, asking about cost per task, allowed quality drop, latency metric and percentile.

*Annotation:* restrictions are gathered a single time, after findings, as multiple choice. The call holds at most four questions, and each first option carries the label "(Default)". Since the session began with a question, that question was answered in full before anything was asked. Without an eval, the quality question would be skipped and results labeled "quality not checked".

**Step 3: the price.** With the answers in, the workflow states the expected cost of the timing runs, asks for approval and ends its turn.

*Annotation:* up to this point no API money has been spent on measurement. An unanswered spending request resolves to "nothing billed". The request is placed after the restrictions call because it is priced on those answers, and because a request printed ahead of that call never gets a reply.